To show recently changed work first, a consulting firm's review tool lists cloud-run sessions from Anthropic's Compliance API sorted by last update. After the developer added that sort, throttling began sooner and the rate-limit headers started showing unfamiliar numbers.

A remote session list request with `order_by=updated_at` has an extra, lower limit for that order. Once the shared limit (600 requests per minute for each parent organization) lets the request through, it counts against the lower limit as well.

The `anthropic-ratelimit-requests-*` headers on these responses describe whichever of the two limits refused the request. When neither refused it, they describe the one with fewer requests left. The tool should pace its `order_by=updated_at` list calls separately, slow them as `anthropic-ratelimit-requests-remaining` falls, and avoid assuming that the figure always refers to the shared limit. On a 429, it waits the seconds in `retry-after` and keeps its cursor.